Before approving a new library, engineering manager Lena fills in a spreadsheet by hand: how complete it is, how well it follows the standard, and whether anyone is committed to keeping it up. Her team wants to connect its ticketing system to AI applications and could write the work in Go, Java or PHP.

For the official Model Context Protocol (MCP) SDKs, that assessment already exists as a tier. The SDKs are classified into tiers based on three criteria: feature completeness, protocol support, and maintenance commitment. In the 2026-07-28 MCP documentation, Go is Tier 1, Java is Tier 2 and PHP is Tier 3. Lena can record each candidate's tier and read the SDK Tiering System page for details on what each tier means. Supported protocol revisions are a separate check, made in each SDK's own documentation.